**The Fingerprint connector for Claude: an overview**

Fingerprint is a device intelligence platform used for fraud prevention. Device intelligence here refers to the signals that Fingerprint captures about a site's traffic, which include bot detection, VPN usage, browser tampering and visitor behavior. The platform gathers these signals on a site's highest-risk pages and actions. Login, checkout and account creation are the examples given in Fingerprint's Claude marketplace listing.

The connector in the Claude marketplace is called the Fingerprint MCP Server, and it links Claude directly to this platform. Through it, a user can do two kinds of work: query identification events and manage a Fingerprint workspace. Both serve the purpose of detecting bots, account takeovers and suspicious activity. The listing summarizes the product in the phrase "Fraud prevention through device intelligence."

Three groups make up the intended audience: fraud analysts, developers and security teams. Fingerprint's listing says that the server lets these users investigate suspicious activity and understand traffic patterns more quickly.

The main change that the connector brings is in how the data is reached. According to the listing, a user queries the device intelligence data conversationally, with no dashboards or manual correlation required. The user writes a question in the conversation, and Claude queries that user's Fingerprint workspace and, in the listing's words, "returns insights in seconds." The statements about speed are Fingerprint's own description of its connector.